**Worked example: filtering a model preference order by Microsoft Foundry hosting**

A research agent tries models in a preferred order and relies on on-demand compaction, the Messages API beta in which Claude returns a signed summary block that stands in for earlier messages. The agent ships to customers on both Microsoft Foundry offerings. Because model support for the feature follows the host, the code must know whether a deployment is hosted on Anthropic or hosted on Azure, where fewer models are listed.

This plain Python keeps only the preferences listed for Azure hosting. The strings are display names used for the check, not request values.

```python
NOT_LISTED_ON_AZURE = {
    "Claude Fable 5.2", "Claude Fable 5.1", "Claude Fable 5",
    "Claude Mythos 5.2", "Claude Mythos 5.1", "Claude Mythos 5",
    "Claude Opus 5.6", "Claude Opus 4.7", "Claude Opus 4.6",
    "Claude Sonnet 4.6",
}

preferences = ["Claude Opus 5.6", "Claude Opus 5.5", "Claude Opus 4.7", "Claude Haiku 5.5"]
on_azure = [m for m in preferences if m not in NOT_LISTED_ON_AZURE]
# ["Claude Opus 5.5", "Claude Haiku 5.5"]
```

The set holds the ten models that have the feature on Microsoft Foundry (hosted on Anthropic) and lack a listing on Microsoft Foundry (hosted on Azure). The filter is valid only because all four preferences are on the Anthropic-hosted list to begin with.

Two Opus entries drop out. Azure hosting covers Claude Opus 5.5, Claude Opus 5 and Claude Opus 4.8, while Anthropic hosting adds Claude Opus 5.6, Claude Opus 4.7 and Claude Opus 4.6 to those. Claude Haiku 5.5 survives: it has the beta on both Foundry offerings, and also on Claude Models on Google Cloud, Anthropic managed and Google managed alike.